Thinking blocks need handling in every Messages API response once code migrates to Claude Opus 5.6 from Claude Opus 5, 4.8, 4.7, 4.6, 4.5, 4.1, Claude Sonnet 5.5, or Claude Sonnet 5. Budget for their tokens as well, since thinking counts toward `max_tokens`. If your interface shows thinking or the text between tool calls, ask for summaries with `display`, spelled `display_` in Ruby and `Display` in C# and Go.